`event.evaluation` on a Claude Managed Agents tool-use event is what a client logs to audit tool permission decisions, specifically its `type` and `reason_code`. Code that reads these values should tolerate ones it does not recognize: branch on known values and pass unknown ones through. A TypeScript client can log the object in its stream loop:

```ts
if (event.type === 'agent.tool_use') {
  console.log(event.id, event.evaluation)
}
```